**Handling a response newer than the one you continued from**

Suppose you tried to resume a paused turn on a message thread, got an error, and while following the thread error table received a response newer than the one you had. It belongs to the same turn and should be handled as that turn's next response. Should it have paused, its token replaces the earlier one for later requests. This rule covers `thread_` error codes on continue requests in Resumable Messages, a beta feature of the Claude API.